A user of Sofia's web-based agent types `/clear`, yet the old messages and the old session title stay on screen. Sofia had planned to scan outgoing text for that exact string, which would miss the command's aliases.

The TypeScript Agent SDK reports the event with `SDKConversationResetMessage`, which has `type: "conversation_reset"`. It is emitted when the session's conversation is replaced without ending the session. In a `query()` call, only `/clear` and its aliases produce this message. On receiving it, mount an empty transcript under `new_conversation_id` and discard any cached session title. The published typings declare the type in Claude Code v2.1.203 and later.

```typescript
import { query } from "@anthropic-ai/claude-agent-sdk";

const transcripts = new Map<string, unknown[]>();
let title: string | undefined = "Old title";

for await (const message of query({ prompt: "/clear" })) {
  if (message.type === "conversation_reset") {
    transcripts.set(message.new_conversation_id, []);
    title = undefined;
  }
}
```